**Q: All I want is "if refused, try another model," nothing fancy. Must I write token-handling code to get the cheaper retry?**

No. When your retry needs no custom logic, choose server-side fallback or client-side fallback. Each of them applies fallback credit for you, so there's no token for you to pass around.

For context, fallback credit is the beta Messages API feature (`fallback-credit-2026-07-01`) that bills a retry on another Claude model as though the conversation had been on that model all along. Redeeming it manually means reading a token from the refusal's `stop_details` and sending it as `fallback_credit_token` on the retry. That work makes sense when you write the retry yourself, and it's unnecessary for the simple behavior you describe.